A code-review finding in Claude Code has to say where the defect is, what it is, and which concrete inputs and state cause the wrong output or crash. Pinning it to a 1-indexed line is optional.

```typescript
const finding = {
  file: "src/average.ts",
  line: 12,
  summary: "Divides by the array length without checking for zero",
  failure_scenario: "An empty array returns NaN instead of 0",
};
```

The repo-relative `file`, the `summary` and the `failure_scenario` are required in each `ReportFindings` finding (TypeScript Agent SDK, Claude Code v2.1.196 or later).